A photographer named Idris has a script that catalogues the pictures on his computer, and he wants an AI application on that computer to use it. His first plan is to run a little web server and have the two programs talk over a local port.

With the Model Context Protocol (MCP), he can skip the web server. MCP supports two transports, meaning mechanisms that carry messages between an MCP client and an MCP server: stdio and Streamable HTTP. Stdio fits his case. It passes messages directly between processes through their standard input and output streams, and it performs optimally because no network overhead is involved.

The condition is that both processes are local and on one machine. Idris builds his script as an MCP server over stdio. If the catalogue later has to be reached remotely, Streamable HTTP is the transport for that.